Safe handling of async tool output belongs in the planning stage, before any code is written for async tools on the Claude Messages API. Async tools, available on select models such as Claude Opus 5.6, deliver a slow tool's result after Claude has gone on working. The safety question is relevant when your tools return text from outside your control. It carries the most weight when a tool takes a risky step, with a deploy or a payment as typical cases.